**Q: Does passing an uploaded file by ID work on every Claude model, or only some?**

It depends on the file type. With the Claude Files API, referencing a `file_id` (the unique ID returned by an upload) in a Messages request works on all models that support that kind of file. The question to ask is whether your chosen model handles the file type.

Images are the simple case, because all current Claude models support them. For PDFs, model support is documented with the PDF feature, so check there. Other file types used with the code execution tool likewise have their model support documented with that tool. Once a model supports the type, you can reference the file by its ID.